**Decision guide: who handles what when a Managed Agents custom tool is called (TypeScript)**

When a Claude Managed Agents agent invokes one of your custom tools, the session emits an `agent.custom_tool_use` event. It holds the tool's `name`, the call's `input`, and an `evaluated_permission` field that determines whether the client executes the tool. You can handle all of this in your own loop, or hand part of it to the session tool runner in the beta APIs of `@anthropic-ai/sdk`:

```typescript
// runTests is a tool defined with betaZodTool
const runner = client.beta.sessions.events.toolRunner(session.id, { tools: [runTests], maxIdleMs: 0 });
```

Setting `maxIdleMs` to `0` turns off the idle timeout.

| Job | With the runner, who does it? |
|---|---|
| Execute an allowed custom tool call | Runner |
| Send the tool's result | Runner |
| Reconnect the runner's own connection | Runner |
| Send the `user.message` | Your event loop |
| Send `user.tool_confirmation` for paused calls | Your event loop |
| Display the agent's messages | Your event loop |

Choose the runner when you want execution, result delivery and reconnection taken care of. It does not replace an event loop, so plan to run the two side by side.

Adopting it changes your loop in two ways. The branch that answers `evaluated_permission === "ask"` has to cover `agent.custom_tool_use` events in addition to `agent.tool_use` and `agent.mcp_tool_use`. The loop also stops executing custom tools itself, because that is now the runner's work.

Check your SDK version before choosing this route. Install the latest release, since an older runner can execute a call that was denied.